**Claude Java SDK, structured outputs: why does `List<Book>` yield a schema as a field but not as a local variable?**

Generic type erasure explains it. Java keeps generic type information, such as the `Book` in `List<Book>`, for fields in a class's metadata. In other scopes that information is erased.

For a field like `BookList.books`, the Claude Java SDK can therefore derive a JSON schema:

```java
static class Book {
    public String title;
}

static class BookList {
    public List<Book> books;
}
```

A local variable declared as `List<Book>` has the same type in your source code, but no valid JSON schema can be derived from it. When you want Claude to return a list of books, make the list a field of a class such as `BookList` and derive the schema from that class.